Local archiving of a Zoom meeting involves an archive token, which an app obtains through the API Get a meeting's archive token for local archiving. In the list of Zoom's classic OAuth scopes kept by the Zoom plugin for Claude and drawn from Zoom's developer docs, the scope associated with that API is `meeting_token:read:admin:local_archiving`. Its description there reads "View local archiving meeting token information".